How should product comparisons appear as cards in a chat instead of as long paragraphs? A developer working on a mattress company's shopping assistant in Claude Code has that question and is looking for a command to type that would bring up the right design guidance.

With the Claude Code plugin from Claude for commerce, the open-source commerce agent blueprint, installed, asking is enough. Alongside its four commands, the plugin carries six skills, and these load whenever a Claude Code conversation matches them. A conversation about rendering comparisons as components falls under the UI as tools topic.

The other five topics are the architecture, prompt caching, trust and safety, evals, and merchant operations. These six skills belong to the plugin and assist the developer in Claude Code. They are separate from the five skills that the shopping agent loads on demand while serving customers.